`AgentCreateParams` holds the definition of a new Claude Managed Agents (beta) agent in the Anthropic Rust SDK. Its builder receives `name` and `model` ahead of `.build()`. The system prompt and tools follow, chained onto the built value with `.system(...)` and `.add_tool(...)`. Sending the params to `client.beta().agents().create` yields the agent's `id`.

```rust
let toolset = BetaManagedAgentsAgentToolset20260401Params::new();
let params = AgentCreateParams::builder()
    .name("Coding Assistant")
    .model("claude-opus-5-6")
    .build()
    .system("You are a helpful coding assistant.")
    .add_tool(toolset);
let agent_id = client.beta().agents().create(params).await?.id;
```